A general counsel receives a brief from the opposing side asking the court to rule in its favor, packed with record citations. She suspects some of them do not say what the brief claims and wants to find the soft spots.

Step 6 of the civil workflow in the `/claim-chart` skill, in the Litigation Counsel plugin of Anthropic's claude-for-legal repository, is an audit built for someone else's work. It runs in the review sub-mode and applies to an opposing party's motion for summary judgment (MSJ) brief, a motion to dismiss, or outside counsel's draft. For each element, meaning each thing that has to be proved, it asks three questions. Does their cited evidence actually prove it? Where is their chart thin? What is the strongest counter? The same audit works on a draft from her own outside firm.